**Review checklist for an `anthropic_beta_memory` configuration**

Use this list when reviewing Terraform code that declares `anthropic_beta_memory`, the resource in the public-beta Anthropic Terraform provider that manages a text document at a path inside a memory store.

**Are the required arguments present?** `content`, `memory_store_id` and `path` must all be set, while `betas` and `precondition` may be left out. The provider's documented example references an `anthropic_beta_memory_store` resource for the store ID:

```terraform
memory_store_id = anthropic_beta_memory_store.example_beta_memory_store.id
```

**Is the path valid?** A value such as `/projects/foo/notes.md` passes. Confirm each rule:

- It begins with `/` and has between 1 and 20 segments.
- No segment is empty, `.` or `..`.
- It is at most 1,024 bytes long and in Unicode Normalization Form C.
- It has no control characters, format characters, U+2028 or U+2029.
- Its capitalization is intended, since paths are case-sensitive.

**Is the precondition nested correctly?** When `precondition` is set, it requires a nested `content_sha256` attribute. That attribute contains an optional string, also named `content_sha256`, which is the expected hash of the stored memory in 64 lowercase hexadecimal characters. The hash typically comes from a prior read or list call, or it can be computed locally.

**Does `betas` list only what is extra?** The resource always sends `agent-memory-2026-07-22` in the `anthropic-beta` header, along with the provider's `betas`, and the resource's list adds to those. Editing only this list is an in-place update. Should the API stop accepting a value, correct the list and run `terraform apply -refresh=false`.